The Shopify plugin for Claude, according to its marketplace listing, lets a user turn a small business idea into an ecommerce website using Shopify's AI store builder. The listing lays out four steps: the user describes what they sell, creates the store, adds products, and sells online. Connecting an existing Shopify store is presented separately, for people who already have one.